**Q: Quick check: the per-share figure in the initiating-coverage DCF uses the diluted share count, right?**

Yes. In the Task 3 valuation workflow of the initiating-coverage skill, from the equity-research plugin in Anthropic's financial-services repository, the discounted cash flow (DCF) price per share is equity value divided by diluted shares outstanding. That price is then compared with the current stock price to give the implied upside. The workflow's illustrative numbers are:

```
Diluted Shares Outstanding       100M

Price Per Share = $4,619M / 100M = $46.19

Current Stock Price: $42.00
Implied Upside: 10.0%
```

Here $4,619M is the equity value, and a DCF price of $46.19 against a market price of $42.00 yields the 10.0% upside.